# Design note: keeping MongoDB access on the host side of a Claude Managed Agent

**Context.** The Claude Cookbook fraud-review agent (published June 22, 2026, Python SDK, `client.beta` namespace) uses MongoDB Atlas for retrieval and as its system of record. The database credential stays out of the agent's context and sandbox.

**Division of objects.** Claude Managed Agents separates definition from execution. The agent object holds `model`, `system` and `tools`. A session refers to that agent and provisions the sandbox. The agent's tools here are custom tools, which describe a name and input schema while the host application does the work.

**Network setting.** The sandbox runs in a cloud environment whose networking is limited:

```python
environment = client.beta.environments.create(
    name="fraud-review-env",
    config={"type": "cloud", "networking": {"type": "limited"}},
)
```

With this configuration, the host-side custom-tool round-trip is the agent's only path to MongoDB.

**Dispatch.** On the host, a dict called `HANDLERS` pairs tool names with Python functions that take the tool input. Its keys are `verify_mandates`, `get_transaction`, `hybrid_search_similar_frauds`, `detect_fraud_ring` and `record_decision`. `escalate` is a declared tool but not a key, since its answer comes from a person.

**Runtime.** The application opens the session's event stream, sends the queue of pending transactions, and hands control to the cookbook's function `run_gate_loop`. When the agent emits an `agent.custom_tool_use` event, the session idles with `stop_reason == "requires_action"` until it gets an answer. The loop serves data-tool calls automatically from `HANDLERS` and stops for a human when the call is `escalate`. Each result goes back as a `user.custom_tool_result` event, and the session resumes.